**Fewer findings than expected from a big codebase**

A short list of findings after scanning a large repository with the Claude Security plugin in Claude Code is a reason to look further. One run at the default depth, `medium`, can leave out findings that additional scanning reports. You have three options: run the scan a second time, raise the depth, or do both. Raising the depth means choosing `high` scan effort, which you name in the request:

```text
/claude-security scan my public API code at high
```